**`plugin_id` and `served_version_id` on Update Plugin**

The Update Plugin endpoint of the Claude Enterprise Plugins API, `POST /v1/organizations/plugins/{plugin_id}`, has one path parameter and one body parameter. `plugin_id` in the path is the Plugin's ID, which starts with `plugin_`. `served_version_id` in the body is a string naming the version to serve to members and pin, and it starts with `pluginver_`. The word `latest` is not accepted there.

```json
{"served_version_id": "pluginver_01KaZmQpRsTuVwXyZ2b4c6d8"}
```